A 404 carrying the text `Local sessions are not available.` means the parent organization has no access to local sessions in the Claude Enterprise Compliance API. A 503 from the same list, retrieve, or messages endpoints signals a temporary condition affecting listings or captured content. For planning request volume, remote session calls face an additional, second request budget, whereas calls that draw solely on the shared Compliance API rate limit include those to the local session endpoints.